Sometimes the Claude Compliance API endpoints for local sessions, which run on users' machines, are unavailable to a whole parent organization. During that time they return 404 whatever session ID is sent, and listing sessions fails too. Changing a key, scope, or setting on the customer side has no effect, though the state can be temporary. The message is `Local sessions are not available.`